**"Read the chain tasks" after a merge**

"Read the chain tasks" is a measurement instruction in the merge step of Anthropic's single-agent-loop-kit. For every eval task that runs both agents of the merged pair, Claude opens the trace even if the task passed. It checks that what the first half found, such as the id or the date, was actually used by the second half. The kit's reason: "A merge that passes by luck shows up here."